When only a chosen set of workspaces should export spans to a particular OpenTelemetry collector, a Claude API telemetry destination (beta) can be limited to an explicit list. Workspaces on the list are covered, and every other workspace in the organization is left out of that destination. On the `BetaTelemetryDestination` object, this allow-list behavior appears as `workspaces.type` equal to `"include"`.